A support assistant built on the Claude Messages API may need to read pages from a company's main site and its docs site, and nothing else. Listing those domains in the web fetch tool definition restricts fetching to them, and the parameter for that is `allowed_domains`:

```json
{
  "type": "web_fetch_20250910",
  "name": "web_fetch",
  "allowed_domains": ["example.com", "docs.example.com"]
}
```

The reverse need, naming sites that should never be fetched, is served by `blocked_domains`. The two parameters are mutually exclusive, so this definition cannot take a block list as well.